Keeping Claude Desktop current on Linux became part of ordinary package upgrades on 2026-07-07. From v1.19367.0, running `apt upgrade` brings in new versions, and a machine with unattended upgrades enabled gets them that way too. The automatic updates are served through the Anthropic apt repository.